**Where on claude.ai/code do I manage my cloud environments? And will my teammates get the ones I make?**

Use the environment selector. On the screen where you start a new session at claude.ai/code, it's the first control in the row under the message box. From there you add, edit, and archive Claude Code cloud environments. You reach that screen by completing web onboarding.

As for teammates, the environments you create are personal to your account. Shared environments are a separate kind that an Owner creates, and they show up in the selector next to your personal ones. Keep in mind that the selector is visible only until you send the new session's first message, so make your choice before you send it.